**Clearing out test prompts sent through the Anthropic API**

Priya builds a recipe-suggestion app and pays for access to the Anthropic API. During a week of debugging she sent hundreds of nonsense prompts. She likes a tidy workspace, so after wiping her own logs she plans to ask Anthropic to remove those particular requests on its side too.

That request falls outside what Anthropic offers. For paid API customers, Anthropic does not support ad hoc deletion, meaning one-off removal, on request, of data that was sent via the API. Priya can drop the task from her list. If she wants to know how the data she sent is kept, Anthropic's information on its data retention practices is the place to look. Her test prompts are not used for training either, unless she has an agreement with Anthropic that states otherwise.